**Is Anthropic's financial services deployment guide just for executives? I'm an engineer and assumed it wasn't written for me.**

Engineers are one of its two intended audiences. Anthropic says its deployment guide for financial services is built for AI leaders deciding where Claude fits inside their firm and for the engineers who will roll it out. That statement comes from "Deploying Claude across financial services," published on May 5, 2026. The contents listed there include a product matrix covering Claude Code, the Claude Platform, and Claude Managed Agents among other products, 10 pre-built finance agent templates, and an adoption playbook with foundation, pilot, and scale phases.